**Math Differentiation in the k12-lesson-differentiation Skill: Rules R1 to R3**

Anthropic's k12-teacher-skills GitHub repository contains `k12-lesson-differentiation`, a skill that adapts an existing lesson into tiered versions for students below, at and above proficiency level. When the subject is math, the skill loads `references/math.md`, which holds its math differentiation pedagogy. That file sets out eight differentiation rules and tells Claude to apply all eight to every differentiated lesson. The first three govern what is produced, what is taught and how below-level students are supported.

Rule R1 fixes the output structure. Claude is to produce one cohesive teacher-facing differentiation plan and three pure student-ready worksheets. The plan covers all levels in a single document, and the worksheets are for students only. Three per-level documents that each mix teacher notes with student problems form a hybrid pattern, which the file names as a specific failure mode never to produce.

Rule R2 preserves the scope of the standard. Every level addresses the original standard, and every element of it stays in play, including the hard cases. The file reasons that the hardest case is exactly what below-level students most need to encounter with scaffolds. Reducing the standard's cognitive scope for those students, it says, "is not differentiation."

Rule R3 is called teach-up via named prerequisite. Below-level scaffolds must route students up to grade-level work and must rest on a prerequisite that the plan names. In the approved pattern, a visual model surfaces a concept from a prior standard, and students then apply that representation to the grade-level problem. Simpler numbers, shorter text or fewer steps alone are marked as the wrong approach.